If TLS keys, a tunnel token or the machine hosting the proxy may be in the wrong hands, containment comes first: the tunnel stack is shut down, its MCP servers are detached, and the tunnel is archived. The operator then reports the suspected compromise to Anthropic support, rotates downstream credentials, and inspects logs before service returns. Those six actions, in that order, form the suspected-breach procedure for MCP tunnels on Claude Platform, a research preview feature. Claude Enterprise has its own version.